PyPI's JSON endpoint for the `anthropic` package shows which releases of the Claude API's Python SDK are published; the versions are the keys under `releases`. A `pip` subcommand answers the same question.

```bash
curl -s https://pypi.org/pypi/anthropic/json
pip index versions anthropic
```

Run either one before writing a pin for an upgrade from 0.x to 1.x, and use the newest 1.x release listed. If no 1.x release appears, stop instead of writing a requirement that cannot be installed.